For Python charts whose colors need to work for colorblind readers, seaborn offers a palette requested by the string `"colorblind"`:

```python
import seaborn as sns

sns.color_palette("colorblind")
```

This is the colorblind-friendly palette that Claude is told to use by the data-visualization skill, which is part of the Data Analyst plugin in Anthropic's knowledge-work-plugins repository on GitHub. The skill also says color should never be the only thing separating series.